Marcus, an evening student who works days as a paralegal, has just installed the Law Student Plugin from Anthropic's claude-for-legal repository and does not know what to type first. He wants the tool to know his courses and the state where he will sit for the bar. The first run is the cold-start interview:

```
/law-student:cold-start-interview
```

This is an about-you interview combined with a materials intake. It concerns Marcus himself rather than an organization, and it covers his classes, his bar jurisdiction, his study materials and his learning style. The style choice is drill-me versus explain-to-me. The plugin is calibrated to the individual student, so these answers come first. Afterward Marcus calls any other skill with the same pattern, since every skill in the plugin is invoked as `/law-student:<skill-name>`, for example `/law-student:study-plan`.